**Code review: a retirement routine for a Claude Managed Agents agent (Java SDK)**

A pull request adds a maintenance method that prints an agent's history and then archives the agent. It uses the beta Managed Agents API in the Anthropic Java SDK, with `client` already initialized and `agent` holding the stored agent object, which bundles a model, system prompt and tools.

```java
System.out.println("History: " + agent.version());

var archived = client.beta().agents().archive(agent.id());
System.out.println("Archived at: " + archived.archivedAt());
```

**Comment 1: the line labelled "History" shows a single version.** An agent is not one record overwritten in place. Each version is fixed, and every update that alters the agent adds another version. Printing `agent.version()` reports only the version this object represents. The full set comes from `client.beta().agents().versions().list(...)`, iterated with `autoPager()`, whose items provide `version()` and `updatedAt()`.

**Comment 2: the archive call itself is right.** `client.beta().agents().archive(agent.id())` takes the agent ID and returns an object describing the archived agent.

**Comment 3: `archivedAt()` returns an Optional.** Concatenating it into the string prints the wrapper instead of the bare value. Unwrap it, for example with `orElseThrow()`.

The revised method applies both fixes:

```java
for (var version : client.beta().agents().versions().list(agent.id()).autoPager()) {
    System.out.println("Version " + version.version() + ": " + version.updatedAt());
}

var archived = client.beta().agents().archive(agent.id());
System.out.println("Archived at: " + archived.archivedAt().orElseThrow());
```

With these changes the log shows one line per version, followed by the unwrapped archive value.